**`request_too_large`: is that measured in tokens?**

No, in bytes. The Claude API returns HTTP 413 `request_too_large` when a request is bigger than the maximum number of bytes allowed, and that maximum depends on the endpoint. On the first-party Claude API the limits are:

| Endpoint type | Maximum request size |
| --- | --- |
| Messages API | 128 MB |
| Token Counting API | 128 MB |
| Batch API | 256 MB |
| Files API | 500 MB |

These figures apply to the first-party API, so check the limits separately if you use another platform. On the first-party API, Cloudflare sends the 413 before your request reaches the API servers.